**We're migrating from the first-party Claude API to Claude Platform on AWS. I assume "AWS" means rewriting our payloads for Converse or InvokeModel?**

Those belong to Amazon Bedrock's `bedrock-runtime`, a different offering. Claude Platform on AWS serves the Claude API at `/v1/{endpoint}`, so your request and response shapes stay as they are.

Three things change:

- The base URL, which becomes `aws-external-anthropic.{region}.api.aws`.
- The authentication method.
- The `anthropic-workspace-id` header, sent on inference and resource requests.

The Anthropic SDK provides a separate client class for this platform, in beta. In TypeScript, for example, it is `AnthropicAws`. Some platform features differ from the first-party API, so check the ones you rely on before moving.